**Worked example: screening four clauses with the triage-nda skill**

Suppose a company receives a draft non-disclosure agreement (NDA) and screens it with the triage-nda skill from the Legal plugin in Anthropic's GitHub repository anthropics/knowledge-work-plugins. Four clauses in this hypothetical draft show how the skill's checklist applies.

*Clause 1 defines confidential information as "all information of any kind whether or not marked as confidential".* This is the overbroad wording that the skill says to avoid. The check also looks for defined standard exclusions and for any attempt to treat publicly available information or independently developed materials as confidential.

*Clause 2 requires the receiving party to encrypt all communications and maintain physical logs.* The skill gives both as examples of impractical, onerous obligations. What it expects is reasonable care, or at least the care the party gives its own confidential information, with use limited to the stated purpose and disclosure limited to people with a need to know who are bound by similar obligations.

*Clause 3 allows sharing with employees only.* The permitted-disclosures check is partly met. It also looks for the right to share with contractors, advisors and professional consultants under similar confidentiality obligations, with affiliates if the business purpose needs it, and as law or regulation requires.

*Clause 4 sets a two-year term with obligations that never expire.* Two years falls inside the standard 1-3 year agreement term. The perpetual obligation does not fit, because 2-5 years of survival after termination is standard, although trade secrets may warrant longer protection.

These findings are not legal advice. The skill tells Claude that qualified legal professionals should review all analysis before it is relied upon.